**A control from a colleague's screen isn't on yours**

During a screen share, Marcus, a data analyst, watches a coworker click a button in Claude Code's chat panel in VS Code. Back at his own machine, he can't find that button anywhere.

When a button or command is missing from the Claude Code VS Code extension, two things are worth checking. The first is the extension's **New Look** setting. The control may need that setting, or it may change depending on it, so Marcus should find out whether either case applies to the button he saw.

The second is the version. Features and commands in the extension have minimum versions, so an older install can lack them. Marcus should open VS Code's Extensions view and update the Claude Code extension there, then look for the button again.